"Where do I download our signing key from Anthropic?" asks a developer at a yacht-charter booking company, who is setting up the back end to prove its identity to `auth.claude.com`.

The question has the direction reversed. In Claude Platform OAuth, the identity provider is never Anthropic. It is a service in your own infrastructure that signs short-lived JWTs for your back end and publishes its public keys as a JSON Web Key Set (JWKS). The charter company runs that service and signs with its own keys.

Trust is established by registration. Workload Identity Federation is the Claude Console feature where your organization registers its identity provider so that Anthropic accepts JWTs signed with your keys. `auth.claude.com` then checks each client assertion, the JWT that authenticates your OAuth app, against the keys registered for its issuer and your app's settings. Claude Platform OAuth is in beta, so details can change.